A small design agency has put a brief-writing assistant on a self-hosted Claude Managed Agents server. Two engineers are in a directory group, and the other staff are in none that the server's configuration mentions. The owner wants all of them to have basic access.

In the `auth.issuers` entry for the agency's OpenID Connect issuer, `default_role` sets the role of a caller whose groups match no `roles` entry. An entry should set `roles`, `default_role`, or both. Neither has a default, and the available roles are `admin`, `developer` and `user`.

```yaml
auth:
  issuers:
    - name: agency
      issuer_url: https://login.example.com
      audiences: [brief-writer]
      roles:
        - group: engineers
          role: developer
      default_role: user
```

Use `default_role` only if every person who can obtain a token for this audience should have access. If outside freelancers could get a `brief-writer` token and should be excluded, the owner would leave the field out and list groups in `roles`.